An online furniture shop limits product descriptions to a fixed length and needs real prices pulled from its own database. Anika, the shop's developer, had been asking Claude through the Claude API to draft and polish each description in one go, then fixing lengths and prices by hand afterward.

A chaining workflow gives her a place to automate those checks. In a chain, the job is divided into smaller Claude tasks that run in sequence, and the developer can optionally insert non-LLM processing, meaning ordinary code with no language model involved, between them. That makes chaining useful whenever outputs have to be processed or validated along the way. Anika's first request drafts the description. Her own code then measures its length and looks up the price, and a second request to Claude polishes the text using those results.